Claude Platform on AWS supports two Anthropic data handling arrangements on top of a baseline policy identical to the first-party Claude API's:

- **ZDR (zero data retention, Legacy):** available on request through the Anthropic account representative.
- **HIPAA readiness:** available, subject to the requirements Anthropic documents as HIPAA readiness on Claude Platform on AWS.

ZDR avoids storing prompts and responses at rest, apart from legal or misuse-related needs, while HIPAA readiness allows retention with safeguards for protected health information.